**I've copied the role policies out of the EFS CloudFormation template. Which parts am I supposed to edit?**

When you create the IAM roles for Enterprise Frontier Safeguards (EFS, beta) customer-owned storage on Amazon S3 with your own tooling, the two kinds of policy get different treatment.

Each trust policy takes exactly one edit: the external ID, set to the value displayed under **Your own tooling** in the **Create in AWS** step of the Claude Console's **Connect storage** dialog. Everything else in the trust policy stays as the template has it.

In each role's permissions, swap the template's references for your real values. These include your region and the ARN of your bucket's KMS key.